The Meeting SDK iOS 5-Minute Preflight Runbook in the partner-built Zoom plugin for Claude offers three quick probes, which are short tests of an integration's health:

- Init/auth succeeds before any join/start attempt.
- The join/start flow completes once on the target platform without stale state.
- The core media controls (audio, video, share) respond to expected events.

They make up the sixth part of the runbook, just ahead of its fast decision tree.